To have a supported Claude model pace its work against a budget that is visible to it, use the Claude Platform feature called task budgets. The defining behavior is that the model sees the budget and adjusts its pacing to it. Using the feature on the Claude API involves a beta header, and the chosen model must be on the supported list.